A list page token from the Compliance API local session list endpoint is still accepted after it turns 24 hours old. Acceptance does not make it safe: the API re-evaluates the old token against the current retention boundary, so a walk that was parked and then resumed with it can skip sessions. After a 503 about retention overrides, which can persist for an extended period, restart the listing without the `page` parameter. Local sessions are sessions that run on users' machines.